# Design note: Claude Code self-hosted runners on hosts with a known kill time

**Context.** Our infrastructure terminates each host at a scheduled moment. The hosts run the self-hosted runner, which executes Claude Code cloud sessions in a self-hosted environment (public beta on Team and Enterprise plans).

**Retire before the kill.** We pass `--retire-at <epoch-seconds>`, which is unset by default and exists for this case. Its value is an absolute Unix timestamp in seconds, not a duration, and we set it with a margin ahead of the kill time. We prefer the flag over `SELF_HOSTED_RUNNER_RETIRE_AT` because of how bad values are handled: a timestamp before 2001 or after the year 5138 is rejected by the flag, while the variable ignores it.

**Push session branches.** We turn on `--push-outcome-on-release`. On a session end that the runner initiates, such as a drain or idle release, primary session branches with new commits go to `origin` before the workspace is deleted. This brings several constraints:

- The push is best-effort.
- The shutdown budget grows by 30 seconds.
- Resuming from the pushed branches requires git 2.29 or later.
- Push access is to be restricted to `claude/*` refs.
- Repositories that a `checkout` hook prepared are skipped, so the `post-session` hook snapshots those.

**Allow a clean exit.** After a session ends, the runner waits `--session-stop-grace-sec` for the Claude process to exit, then force-kills it. Our `SessionEnd` hooks need more than the default 5 seconds, so we raise it to 20. As a variable, that is `SELF_HOSTED_RUNNER_SESSION_STOP_GRACE_MS=20000`, since the variable takes milliseconds.

```bash
claude self-hosted-runner \
  --retire-at 1800000000 \
  --push-outcome-on-release \
  --session-stop-grace-sec 20
```